**Q: We switched off extra usage for our Claude organization for a while. I assume the org-level spend limit amount survives and we won't need to re-enter it when we turn it back on?**

That's correct. On an `organization` limit, the `is_enabled` field of the `SpendLimit` object is `false` while extra usage is switched off for that organization. The `amount` is kept during that time, and it applies again once extra usage is switched back on.

Two details matter if you read this field through the organization API. First, `is_enabled` is a read-only boolean that reflects the extra usage setting. Second, it only varies on the `organization` limit: for every other limit, `is_enabled` is always `true`.